**Q: Am I right that a Redshift Data API batch takes a single parameter list for all of its statements, not one list per statement?**

Yes. `BatchExecuteStatement` in the Amazon Redshift Data API accepts one `Parameters` array, and every statement in the batch shares it, according to the redshift-api skill in Anthropic's claude-tag-plugins repository. Each statement can use a subset of the parameters. The condition to watch is that every parameter must be referenced by at least one statement, so don't leave unused entries in the array. Here `id` is referenced by the first statement only, which satisfies the rule:

```json
{
  "Sqls": ["SELECT * FROM t WHERE id = :id", "SELECT 1"],
  "Parameters": [{"name": "id", "value": "42"}]
}
```

The connection fields are omitted from this example.